**Troubleshooting file access in srt's Windows sandbox**

The behaviours below are by design in Anthropic Sandbox Runtime (srt) on Windows (alpha), where filesystem rules are written as ACEs (NTFS access control entries).

**A masked credential file cannot be read.** `credentials.files` entries get the same DENY as `denyRead` under both `mode: "deny"` and `mode: "mask"`. An access control list has no way to redirect a read, so the masked file is unreadable, as on macOS. Adding an `allowRead` or `allowWrite` at or beneath the entry grants nothing.

**Writes fail in a folder listed in `allowWrite`.** Check whether it sits at or beneath a `denyWrite` path, because the grant is then `READ|EXECUTE` only. A deny that a single command supplies in its `customConfig` ranks against the session's grants in the same way.

**A folder inside a `denyRead` directory is readable.** Look for an `allowRead` on it. ACEs set directly on an object come before inherited ones, and the ranking matches the other platforms.

**Some ACEs remain after `reset()`.** Write grants on `allowWrite` roots, and the denies beneath them, are kept for the next session. The session's other ACEs are removed, with removal refcounted across the user's concurrent hosts via the per-user session DB.

**The host exited uncleanly.** The next `initialize()` runs a crash-recovery pass that cleans up.

**An entry with brackets matches unexpected paths.** If it contains `*` or `?`, it is a pattern, and `[` and `]` form a character class as on the other platforms. The pattern is additionally expanded beneath a folder with those characters in its name. An entry with neither wildcard treats the brackets as ordinary characters of the name.